The editor-facing assistant at a digital magazine files drafts into a document service through MCP tools that demand a login. The OAuth credentials are already stored on Claude Platform, and the developer is staring at her Python session code, unsure where the stored login plugs in.

In Claude Managed Agents (beta), the stored credentials live in a vault, and the connection is made when the session is created. The `vault_ids` argument goes next to `agent` and `environment_id`:

```python
vault_session = client.beta.sessions.create(
    agent=agent.id,
    environment_id=environment.id,
    vault_ids=[vault.id],
)
```

`vault_ids` is a list of vault IDs, so a single vault still goes inside brackets. Anthropic refreshes the tokens, which leaves the magazine's code with no refresh logic to write. A team on Amazon Bedrock should read the Bedrock guide for Managed Agents first, since most session samples need changes on that platform.